**Q: So `agent-overview.html` is a static page, and I still watch live runs in the Console?**

Correct. In Anthropic's launch-your-agent skill, `agent-overview.html` (styled by `overview.css`) is a "spec sheet": a static view of every Claude Managed Agents primitive in use, covering the agent, rubric, tools, connections, memory, schedule, evals and next directions. The skill has Claude Code write the HTML once after the interview. After launch and after each iteration, Claude Code edits only the slots that change, namely the status pill, IDs, run-log rows and verdicts. It is not a script that you run yourself, and live observability stays in the Console.